**Q: If we get Access Transparency enabled, does that lock Anthropic staff out of our Claude API data, or at least narrow when they can look?**

It does neither. Access Transparency is a recording feature: it produces an audit record, delivered through the Compliance API Activity Feed, of human access to your covered content by Anthropic personnel. It does not restrict access, and it does not grant any additional access either.

The purposes for which Anthropic personnel may access your content come from your agreement with Anthropic and the Usage Policies (https://www.anthropic.com/legal/aup). Those purposes are identical with the feature enabled or not. What you gain is visibility, since each human view of covered content appears in your feed as an `anthropic_access` event.